**Extended thinking at a glance**

The setting assigns Claude a fixed thinking budget through `budget_tokens`. It is deprecated and intended for earlier Claude models where adaptive thinking isn't available. These models support it on Claude Platform:

- `claude-haiku-4-5-20251001`
- `claude-opus-4-5-20251101`
- `claude-sonnet-4-6`
- `claude-opus-4-6`
- `claude-mythos-preview`

Requests that set `budget_tokens` can be migrated to adaptive thinking and effort.